**Reading a Rust Files API request backwards, from the answer to the disk**

One way to learn a request in Anthropic's Rust SDK is to start at the output and ask what each value needs. The goal here is a printed summary of a PDF sent through the Files API.

The last line sends the request and prints Claude's text:

```rust
println!("{}", client.messages().create(params).await?.text());
```

It depends on `params`, which `MessageCreateParams::new` builds from the model name `"claude-opus-5-6"`, an array holding the user message, and the number `16000`:

```rust
let params = MessageCreateParams::new("claude-opus-5-6", [question], 16000);
```

That in turn needs `question`. This user message holds two content blocks, the elements that make up a message: one refers to the PDF, the other carries the instruction.

```rust
let question = MessageParam::user([
    DocumentBlockParam::from_file_id(&file.id).into(),
    ContentBlockParam::text("Summarize this report."),
]);
```

The `&` passes the ID by reference, and `.into()` lets the document block sit in the same array as the text block. `DocumentBlockParam` and `ContentBlockParam` are both imported from `anthropic::types::messages`.

Now `file` is missing. It is the object returned by the upload, and its `id` is what the document block uses:

```rust
let file = client.files().upload(upload).await?;
```

The chain ends at `upload`. Since the PDF is stored on disk, `Upload::from_path` builds it, with `.await?` coming before the media type:

```rust
let upload = Upload::from_path("report.pdf").await?.content_type("application/pdf");
```

Two imports sit above everything:

```rust
use anthropic::Upload;
use anthropic::types::messages::{ContentBlockParam, DocumentBlockParam};
```

Stacked in reverse order, these six snippets give the request in the sequence in which it runs.